**Which sites to allow** is the setting on individual Claude plans that chooses which hosts shell commands in a Cowork task can reach. To find it, open **Settings > Capabilities**, make sure **Use the internet while making files** is on, and click **Manage** beside **Allowed websites**. The Free plan is different: it shows the **Use the internet while making files** option, but **Allowed websites** doesn't appear there.